Halfway through a long literature search, a lab's research engineer sees that her agent is still fetching papers and that its cost is climbing. She started the run with no limit, planning to add one if things got expensive.

In Claude Managed Agents that plan does not work. A session created without the `budget` field is uncapped, and a budget (an enforced spend cap on one session) can only be attached at creation. A session created without one can never gain one later, so the decision has to be made up front.

For her next run she passes `budget` to `sessions.create`, with the `managed-agents-2026-04-01` beta header:

```json
{"type": "limit", "max_list_cost": {"currency": "USD", "amount": "2500"}}
```

That caps the session at $25.00, since the amount is in cents. A cap set at creation can afterwards be raised, lowered or removed with `sessions.update`.